Code written by one of CodeRabbit's agents is kept apart from other jobs and from CodeRabbit's own systems. Each agent's code gets an isolated Linux microVM with a filesystem and network of its own, supplied by Vercel Sandbox. Long-running jobs also need to pause, resume and finish without running into a time limit, and the coordination that allows this comes from Vercel Workflows. Anthropic described both roles on September 23, 2026.